**Decision guide: matching a scArches symptom to its remedy**

Anthropic's bio-research plugin contains a scvi-tools skill whose reference file on scArches (single-cell architecture surgery) explains how to map a query, meaning new single-cell data, onto a pre-trained reference model. The questions below follow four of the issues in that file's troubleshooting table.

*Did the run end in a memory error?* The stated cause is a large query. The recommended response is to process the query in batches.

*Is there a version mismatch?* This arises, per the file, when the scvi-tools version differs. Switch to the scvi-tools release with which the reference model was trained.

*Did mapping finish, but with many low-confidence cell-type predictions?* The skill's explanation is that the query contains novel cell types. Manual annotation of the low-confidence cells is the listed solution.

*Is the mapping onto the reference poor?* Here the table's cause is "Query too different", and its advice is worded as an option to weigh: "Consider retraining with combined data". Combined data means the reference and query datasets joined together. The same file notes that retraining on combined data does not preserve the reference exactly but may give better results.

The four cases fall into two groups. Memory errors and version mismatches are traced to query size and software, so their remedies are operational: batching in one case, aligning the scvi-tools version in the other. Low confidence and poor mapping are traced to what the query contains relative to the reference. These last two call for different kinds of work, since novel cell types are handled by labelling the uncertain cells by hand, while a query that departs too far from the reference may justify training a new model on both datasets.